Mei is new to her team's codebase and is watching Claude refactor a billing module. She doesn't understand a retry function that came up earlier, but she doesn't want her beginner's question mixed into the refactoring conversation. Pasting the code somewhere else would lose the background.

A side chat in the Code tab of Claude Desktop fits this. It lets her ask Claude a question about the current session without derailing it, whether to understand a piece of code, check an assumption, or explore an idea. The side chat can read everything in the main thread up to that point, so Mei needn't explain the refactor again. Its answers aren't added to the main conversation automatically.

She opens one by typing `/btw` in the prompt box, asks about the retry function, closes the side chat, and returns to the main session.